Switching models can change how a long conversation gets summarized, since the Claude Messages API picks its built-in summarization wording according to the model. Two things stay constant: Claude is told to record what a later context window will need to continue the task, and to put it inside `<summary></summary>` tags. In one variant, the listed items include state, next steps and learnings. This text is the default summarization prompt of threshold compaction, the beta `compact_20260112` edit, and it applies when no custom `instructions` are set.